**Q: How do I know my CLI message actually reached the cloud session?**

Check the confirmation that Claude Code prints. When `claude -p "your message" --cloud <session-id>` sends your message to a cloud session, the terminal shows `Sent to cloud session.`, then the session ID, then a claude.ai/code link for viewing the session:

```
Sent to cloud session.
Session ID: session_01HJKLMNOPQRSTUVWXYZ
View: https://claude.ai/code/session_01HJKLMNOPQRSTUVWXYZ?from=cli&m=0
```

This output confirms the send only. It doesn't include Claude's reply, because the CLI queues the message and exits without waiting for one. Open the `View:` link to follow what happens in the session next.